Which Anthropic SDK feature suits work that cuts across many Claude API calls? A developer may want traffic logged, may need retry behavior of their own design, may wish to annotate outgoing requests, or may want a request that Claude declined sent on to a fallback model. All four are cross-cutting concerns, and the feature meant for them is middleware (also termed an interceptor), the hook that runs developer code on a request's way out and on the response's way back.